**Didn't formalizing Working Groups and Interest Groups add a round of elections and appointed leaders to MCP governance?**

No. SEP-1302, the Model Context Protocol proposal created on 2025-08-05, was designed to avoid that: its authors did not want new elections, appointments or other notions of leadership. It relies on roles that were already in place. Community moderators give the thumbs-up to new groups, core maintainers can veto, and maintainership status stays unchanged.

The one new notion is the facilitator, an informal role for shepherding a group's discussion. Because facilitators nominate themselves, the role introduces no new governance process. SEP-1302 is Final and preserved as a historical record of the design as accepted.